`/ip-legal:customize` is a skill in the ip-legal (IP Counsel) plugin of Anthropic's claude-for-legal GitHub repository. It lets a user change one thing in their IP practice profile, such as a risk posture or an escalation contact, without re-running the whole cold-start interview that first wrote the profile and without hand-editing YAML. The skill is meant for requests like "change my [thing]", "update my profile", "edit my config" or "customize". Its argument is either a section name or a description of the change:

```
argument-hint: "[section name, or describe what you want to change]"
```